**Claude Tag version** is the setting that moves a Slack channel off the Legacy version left from the earlier Claude in Slack app. In the Claude Tag admin settings, open the channel's page under **Claude's access > Channels**, go to its **Advanced** tab, and set the value to **New**. After that change, the guest setting decides whether Claude answers in channels that include guests and in Slack Connect channels.